**Does Anthropic expose Claude Code metrics over HTTP, or do I have to read them off a screen?**

There is an HTTP endpoint for this. The Claude Code Analytics Admin API is served at `/v1/organizations/usage_report/claude_code` on `https://api.anthropic.com`. It returns usage and productivity metrics for the Claude Code users in your organization, aggregated per day. Organizations call it to analyze developer productivity and to feed dashboards that they build themselves.

The endpoint belongs to the Admin API, so requests need Admin API credentials, such as a Console Admin API key. It is offered on the Claude API. If you run Claude Platform on AWS, the Usage page in the Claude Console is where Claude Code usage appears instead.